An error of `1001 user does not exist` or "invalid access token" on a Zoom REST API call shaped like the following often traces back to how the user is identified in the path:

```
users/{id}
```

A Server-to-Server OAuth app should put a real userId or email there where required and should not write `me`, whereas a User OAuth app addresses the user as `users/me/...`. The partner-built Zoom plugin's Token + Scope Playbook, in Anthropic's knowledge-work-plugins repository, covers this in its second step, "Verify `me` Keyword Rules".